Encrypting a workspace's data with your own key is optional under Enterprise Frontier Safeguards (beta) on Claude Platform on AWS, and it carries two consequences. The attachment can't be undone, and some features get turned off. A team that accepts both first creates a customer-managed key and registers it with Anthropic. It then opens the workspace's Data retention page in the Claude Console and picks that key under **Encryption key**.